**Q: On Windows I ran `start "claude-cli://open?..."` in `cmd.exe` and my Claude Code link didn't launch. Isn't that how you open a URL?**

The catch is that `start` in `cmd.exe` treats its first quoted argument as a window title, so your quoted deep link (the `claude-cli://` URL that opens a Claude Code session) was read as a title. Pass an empty title before the URL:

```cmd
start "" "claude-cli://open?repo=acme/payments&q=review%20open%20PRs"
```

In PowerShell, use `Start-Process` with the URL:

```powershell
Start-Process "claude-cli://open?repo=acme/payments&q=review%20open%20PRs"
```

Both commands depend on the `claude-cli://` handler that Claude Code registers on the machine. On success, a new terminal window opens with Claude Code running and the prompt pre-filled.